The owner of a wedding-planning business is offered an assistant that watches over vendor bookings day and night. He worries that something working around the clock must be consuming model usage every minute, including at three in the morning when nothing happens.

Anthropic's November 13, 2026 guide "Building always-on agents" explains that an always-on agent is not actually "always on." The phrase only describes the user experience. The agent runs as a repeating cycle of brief runs separated by long stretches asleep, and no tokens are spent during those stretches. In a run, the agent receives an event, completes its task, and saves information about what happened. It then goes back to sleep, and the cycle repeats indefinitely. If no event arrives overnight, an assistant built this way is asleep; when a florist's message comes in as an event, a brief run handles it.